**The Claude Approvals check failed with `No rule applies to "src/app.go"`, but we definitely have rules for that path. Why?**

Having rules for the path is part of how this failure arises. Under an enforced policy, the check fails with a title such as **No rule applies to "src/app.go"** when rules cover a changed file, the `if` condition is false in every one of them, and the file isn't protected (a protected file is one that controls review, such as the policy file).

A rule normally covers a file regardless of what its `if` says, but it applies only when the condition is true or absent. Your file is covered with nothing applying. Fix it in `.claude/approvals.yml` by covering the path with a root rule that omits `if`, such as one with `paths: ["**"]`.